Gabriel does cost reporting for a design agency and has a script that records what each agent thread cost once it is retired. The script expects the cost to be a bare number, and he also plans to add up the threads to get a session total.

In the response to Archive Session Thread (Claude API, Managed Agents beta), `usage.list_cost` is an object. Anthropic's example shows a string `amount` and a `currency`:

```json
"list_cost": {
  "amount": "2500",
  "currency": "USD"
}
```

Gabriel parses `amount` from a string and stores `currency` beside it. The figure is the thread's cumulative cost at public list rates, and it is absent until cost tracking is available for the thread. Summing threads won't match the session exactly, because each figure is rounded to the nearest cent independently and the session's `usage.list_cost` also includes session runtime. The session figure is authoritative, and budgets are enforced against it.